A QA engineer, Zsofia, wants to test a new server by hand and ask which address patterns it offers. She has nothing to filter by and is unsure what to put in the message body.

In the Model Context Protocol (MCP), version 2026-07-28, the method for listing a server's resource templates is `resources/templates/list`. A full request looks like this:

```json
{
  "jsonrpc": "2.0",
  "id": "list-resource-templates-example",
  "method": "resources/templates/list",
  "params": {
    "_meta": {
      "io.modelcontextprotocol/protocolVersion": "2026-07-28",
      "io.modelcontextprotocol/clientInfo": {
        "name": "ExampleClient",
        "version": "1.0.0"
      },
      "io.modelcontextprotocol/clientCapabilities": {}
    }
  }
}
```

The `params` object is required, and here it holds only `_meta`. Inside are the protocol version, the client's name and version under `io.modelcontextprotocol/clientInfo`, and an empty object for `io.modelcontextprotocol/clientCapabilities`. Zsofia copies this message, picks her own `id`, and substitutes the name and version of her test tool.